**Why Claude didn't carry something over from the rest of Slack**

Kwame, a warehouse supervisor, knows that Claude has noted his company's naming conventions for the Slack workspace. In a private message with two shift managers and Claude, he asks for a label list, and Claude shows no sign of knowing those conventions.

Claude Tag keeps memory separate in a group DM, a Slack direct message among several people. Claude keeps notes for that group DM and reads only those notes there. It doesn't read the workspace notes, and it doesn't add to them either.

Kwame should state the naming conventions in the group DM itself so Claude has them for the task. The separation also runs the other way: what the three of them work out with Claude in the group DM doesn't get added to the workspace notes.